**A cleanup that refuses to delete**

Dmitri is tidying up finished jobs on Friday and removes one with `claude rm`. The command prints `kept <id>` along with a reason that mentions a process ID, and the session's folder is still there. He suspects a bug.

The refusal is deliberate. Claude Code v2.1.227 changed deletion of background sessions so that a session and its worktree (the git checkout it works in) were kept while another live Claude Code session was running inside that worktree directory. In agent view, the research-preview screen opened with `claude agents`, the row showed `not deleted` and the footer gave the reason. From the shell, `claude rm` printed `kept <id>` with a reason naming the other session's process ID. Earlier releases removed the worktree while the other session was still working there. The process ID tells Dmitri which session is still using the directory.